`/legal-clinic:customize`, in Anthropic's legal-clinic plugin, directs Claude to flag the tension when a requested change would leave the clinic profile internally inconsistent. It gives two examples: a formal review queue turned on alongside an informal supervision note, and a practice area turned on with no jurisdiction rules configured. A separate guardrail in the skill reads "One change at a time," and tells Claude not to re-ask the whole setup interview.